A fintech team's reconciliation assistant uses a Claude Enterprise MCP tunnel installed with Helm. Nobody there creates Kubernetes Secrets by hand; a secrets tool fills them in. The tool has updated the tunnel's credential, yet the pods carry on as if nothing changed.

The tunnel client reads its connect token at startup, so running pods need a restart to pick up the new value. When a secrets tool writes the token, the install keeps the same Secret and follows two steps:

1. Have the tool write the new token, and confirm that the Secret holds it.
2. Change `tunnel.tokenVersion` in `values.yaml` to any new value and apply the change, which restarts the pods.

The team then waits until no old pod is left and each new pod is Ready, meaning connected to Anthropic. The old token stays active until no install uses it.